A recent graduate with machine learning experience is looking for firms in the Asia Pacific region that are adding people rather than cutting them. Quantium, the AI and data analytics company headquartered in Australia, described itself as one of those in a Q&A with Anthropic. Justin Spratt, its Executive, AI Partnerships, said: "The bottleneck today is actually hiring." At the time of the interview, he said, Quantium was bringing roughly 100 new AI-skilled people into its 1,200+ person organization just to keep pace with the work in front of it. Spratt tied that workload to demand across more industries than people assume, naming retail, financial services and mining, and to growing demand for AI-native engineers and the consultants who pair with them.